Administering the contest was the stated purpose for which Anthropic used entrants' email addresses and the information tied to their referral links, and Anthropic's Privacy Policy set out how that was done. This privacy term was part of the Official Rules for a referral promotion offered to Claude.ai account holders in 2025, the Claude 4 Invite Sweepstakes.